`client.beta().messages().toolRunner(...)` builds a `BetaToolRunner` in Claude's Java SDK, and the call is identical whether or not you plan to stream. What you iterate makes the difference: `runner` yields `BetaMessage` objects, while `runner.streaming()` yields a stream for each turn, which should be closed after use. The tool runner is in beta, and `calculateSum` is a tool defined earlier.

```java
BetaToolRunner runner = client.beta()
    .messages()
    .toolRunner(MessageCreateParams.builder()
        .model(Model.CLAUDE_OPUS_5_6)
        .maxTokens(1024)
        .addUserMessage("What is 15 + 27?")
        .addTool(calculateSum)
        .build());

for (StreamResponse<BetaRawMessageStreamEvent> stream : runner.streaming()) {
    try (stream) {
        stream.stream().forEach(event -> IO.println("event: " + event));
    }
}
```